Writing the server for an inventory chart, a warehouse software engineer wants a few lines that keep results small enough for chat hosts. The payload-budgeting reference of the `build-mcp-app` skill (mcp-server-dev plugin, anthropics/claude-plugins-official) gives this TypeScript example:

```ts
const MAX = 130_000;
let out = rows;
if (JSON.stringify(out).length > MAX) {
  const keep = referencedFields(spec); // field: + datum.X refs
  out = rows.map((r) => pick(r, keep));
  if (JSON.stringify(out).length > MAX) {
    const per = JSON.stringify(out[0] ?? {}).length || 1;
    out = out.slice(0, Math.floor(MAX / per));
  }
}
```

If the serialized rows exceed `MAX`, the code keeps only the columns that the rendering spec references. If the pruned result is still too large, it estimates per-row size from the first row's JSON length and slices to `Math.floor(MAX / per)` rows. The 130,000 figure sits under the roughly 150,000-character cap of claude.ai and Claude Desktop.